The AI Fluency Index analysis, which Anthropic published in February 2026, used two Claude models for different jobs. Claude Sonnet 4 performed behavioral classification, determining whether each of 11 AI fluency behaviors was present or absent in a Claude.ai conversation. Claude Haiku 3.5 performed language detection on the conversations.